**Claude Mythos 5.2**

Claude Mythos 5.2 (`claude-mythos-5-2`) is the counterpart to Claude Fable 5.2 for organizations verified through Anthropic's verification programs, such as the Cyber Verification Program. It has the same capabilities as Claude Fable 5.2. Confirm that your organization has access to Claude Mythos 5.2 before you switch model IDs. The switch from Claude Mythos 5.1, in Python:

```python
model = "claude-mythos-5-1"  # Before
model = "claude-mythos-5-2"  # After
```